# True or false: leaked MCP tunnel tokens in Claude Enterprise

An MCP tunnel has setup tokens, whose holder can add or revoke a certificate authority (CA), and connect tokens, which clusters and hosts use to connect. Judge each statement before reading the answer.

**1. You should confirm that a token was copied before acting.**
False. Suspicion is enough. An Owner starts immediately on the tunnel's page, whether a token was found where others can read it or someone is only suspected of copying it.

**2. The leaked-token steps also handle a setup token and a connect token exposed together.**
False. They cover one kind of token. When both kinds, stored keys, a host, an Owner's account or anything else could be exposed, check first when to respond to a compromise.

**3. Deploying new connect tokens is part of the response only when a connect token leaked.**
True.

**4. Revoking a connect token interrupts service.**
True. Every cluster or host using it is disconnected until it receives a new token.

**5. After that revoke succeeds, work pauses until the token's open connections end.**
False. The response continues without waiting.

**6. A revoked CA keeps working for a grace period.**
False. Installs still using it see requests fail immediately, until an Owner adds it again or the engineer replaces it.

**7. Adding a revoked CA again is always acceptable.**
False. A CA whose key could be exposed must never be added again.

**8. Stopped installs are skipped when listing the CAs in use.**
False. The CA fingerprint is printed for each install, including stopped ones and those sharing a cluster or host. An added host uses the CA of its first host.